**Q: I'm new to this codebase. In the archived riv2025-long-horizon-coding-agent-demo repo, what happens inside the container between startup and the agent writing its first code?**

Two Python files split the work. First, `bedrock_entrypoint.py` initializes the container: it fetches the GitHub token from AWS Secrets Manager, clones the harness repo (the codebase that runs the agent), sets up SSH and installs a post-commit git hook.

Next, `claude_code.py` takes over as the agent loop. It loads `BUILD_PLAN.md`, the specification of the app to build, along with the system prompts. It sends the initial message to Claude through the Claude Agent SDK, using the model `us.anthropic.claude-opus-4-6-v1` on Amazon Bedrock, and then runs an async loop that processes tool calls.